Kenji, a new product manager for a warehouse scheduling tool, has grouped his users into clusters and needs a consistent layout for describing each one.

The persona template in the synthesize-research skill of Anthropic's product-management plugin gives him one. It opens with this line:

```
[Persona Name] — [One-line description]
```

Six parts follow. "Who they are" covers role, company type and size, experience level and how they found the product. "What they are trying to accomplish" covers primary goals, jobs to be done and how they measure success. "How they use the product" covers frequency, depth, key workflows and companion tools. "Key pain points" lists the top 3 frustrations or unmet needs plus workarounds. "What they value" includes what would make them switch or churn. "Representative quotes" holds 2-3 verbatim quotes that capture the persona's perspective.